**I disabled web search in claude.ai admin settings and kept our Domains list tight, yet Claude still searches the web in Slack channels. Is that a hole in the sandbox?**

It isn't. The web search capability setting in claude.ai admin settings governs claude.ai chat, not Claude Tag channels, and no setting turns web search off for channel sessions.

Your Domains entries and egress settings don't apply either, because web search runs on Anthropic's servers rather than from the channel sandbox. A search opens no new path out of the sandbox: search requests travel to Anthropic the same way the session's model traffic already does.